To have Claude repeat a job such as variance commentary every weekday, describe the job along with its frequency. Claude may respond with a proposed schedule, which you review and then confirm with the **Schedule** button. When Claude offers none, there is a second path: **Scheduled**, then **New task**, then **Create with Claude**. Either path creates a scheduled task. Because it runs with no one watching, use it only for work that doesn't access sensitive files.